**Working backward from Claude's JSON to the schema that shaped it**

Claude Opus 5.6, asked to extract key information from an email in which John Smith wants a demo of the Enterprise plan, returns JSON such as:

```json
{"name":"John Smith","email":"john@example.com","plan_interest":"Enterprise","demo_requested":true}
```

That shape comes from structured outputs with the raw schema below, passed in `output_config.format`. Three values are strings and one is a boolean because `properties` types them that way.

```json
{
  "type": "object",
  "properties": {
    "name": {"type": "string"},
    "email": {"type": "string"},
    "plan_interest": {"type": "string"},
    "demo_requested": {"type": "boolean"}
  },
  "required": ["name", "email", "plan_interest", "demo_requested"],
  "additionalProperties": false
}
```

Every field is listed under `required`, and `additionalProperties` is set to `false`, as it must be on each object.